Papermark, whose plugin lets users manage data rooms and tracked documents from Claude, holds two certifications according to its Claude marketplace listing: SOC 2 Type II and ISO 27001. The listing states this in the same sentence that says the product is built for private equity, finance teams, venture capital and founders.